Before writing an HTTP wrapper for pulling chat attachments out of Claude, a platform engineer named Oskar wants to know which headers his code has to be able to set.

The Claude Compliance API's "Download file content" endpoint, `GET /v1/compliance/apps/chats/files/{claude_file_id}/content`, lists two headers. The first is `anthropic-version`, a string. The second is `x-api-key`, an optional string. Oskar can include `anthropic-version` on each call and treat `x-api-key` as a field that may be left out.

A request without `x-api-key` looks like the curl call below, which sets `anthropic-version` to `2026-10-21` and sends a Compliance API key as a bearer token in the `Authorization` header:

```bash
curl https://api.anthropic.com/v1/compliance/apps/chats/files/$CLAUDE_FILE_ID/content \
    -H 'anthropic-version: 2026-10-21' \
    -H "Authorization: Bearer $ANTHROPIC_COMPLIANCE_API_KEY"
```